Noor's script for starting runner machines sometimes needs two minutes and gets cut off. Her morning queue also clears only a few sessions at a time.

Two flags on the Claude Code self-hosted orchestrator (public beta on Team and Enterprise plans) govern this. `--hook-concurrency <n>`, default 4, limits how many `spawn-runner` hooks run in parallel and also how many spawn requests are claimed per poll. `--hook-timeout <sec>`, default 60, terminates the hook's process tree after that many seconds.

The timeout plus its 5-second kill grace must stay below `--expected-spawn-seconds`, the expected time until a runner registers (default 120). The orchestrator enforces that at startup, so a 130-second timeout needs a larger expected time:

```
claude self-hosted-runner orchestrator --hooks-dir /etc/claude/hooks \
  --hook-concurrency 8 --hook-timeout 130 --expected-spawn-seconds 240
```